**Tenant-wide consent undoes per-user write limits**

**Grant admin consent for {your organization}** on the **M365 MCP Server for Claude** app's **Permissions** page approves the write scopes for every user, as does the admin consent link. Where write actions on the remote Microsoft 365 connector for Claude Desktop on 3P are limited to specific users, neither is the fix for a failed write action, even if a permission error points to them. Add the missing scope to that user's grant instead. After using either one to approve a permission that Anthropic adds later, revoke the tenant's write scopes again.